The `compact-2026-09-04` beta header changes how the Claude API treats an empty summary at the start of a message thread. When threshold compaction (beta, `compact_20260112` edit) writes no summary, the `compaction` block's `content` is `null`. A thread created from that block with this header fails with a 400 error. Without the header, the API skips the block, reports no error, and creates a thread that holds none of the earlier conversation. In both cases the block is unusable as a starting point, so inspect `content` before you send the create request.